Hana builds mobile apps alone and moves among several AI tools during the day. She writes code in two editors, runs an agent for larger changes and brainstorms in a chat app. She would like all of them to draw on one memory service without a separate credential for each, and she has no wish to maintain a server.

Mnemoverse's listing for MCP Memory, a plugin in the Claude marketplace, addresses both points. It promises "one key across Claude Code, Cursor, VS Code & ChatGPT, no infra to run." According to Mnemoverse, then, a single key works in those four products, and Hana has no infrastructure to operate, since the memory is offered as a hosted service. Her practical check is whether her tools are among the four named: Claude Code, Cursor, VS Code and ChatGPT.